Priya, a second-year nursing student, uses an AI tool to summarize readings and draft study notes. Lately she feels she accepts whatever it produces and no longer knows who is really in charge of her studying. She wants something that addresses that feeling directly.

The Claude Academy course AI Fluency for Students has a lesson on this. Lesson 5, titled "Being the human in the loop," covers two connected things. The first is what it means to be "the human in the loop" in AI interactions, that is, the person who makes the decisions and steers the exchange. The second is how to develop a personal commitment to responsible AI use. Priya can work through Lesson 5, watch its video, and complete its exercise, which helps her turn that commitment into a written policy for her own AI use.